Evidence that no Access Transparency event was removed or altered after being committed to the log comes from what you store at the end of each check: the signed checkpoint you verified and a record per verified event. The following check begins from these. Seven steps come before the save. You get the verifier keys, obtain the newest checkpoint, compare its origin line, and validate its signatures. After that you prove append-only growth, prove event inclusion, and re-examine events already seen. Together with the save, these make up one full verification run of the beta transparency log served by Anthropic's Compliance API.